The iManage Work Connector for MCP is described in the Claude marketplace as a secure link between Claude and governed iManage content. On the question of access, the iManage Work listing states that the connector ensures Claude's access is permission-bound and auditable, and that this holds as an organization's AI strategy evolves.